**79x, 7x and 16 MB: one Claude Code release**

Session transcripts up to 79x smaller in edit-heavy sessions, along with bounded checkpoint disk usage, came from pruning file-history backups that had been superseded. Tool rounds up to 7x faster at high tool counts came from caching tool-pool assembly, which lowered the CPU cost per tool call in print/SDK sessions with many MCP tools. A 16 MB bound replaced a file edit read cache that pinned as many as 1,000 full files. All three figures are claims from the changelog of Claude Code 2.1.208.